Replay protection for workload authorization grants, the beta JWTs that Anthropic sends for agents in Claude Managed Agents, means refusing a grant whose unique ID your authorization server has accepted before. That ID is the `jti` claim. Grants that are expired or not yet valid are caught by a separate test, which requires the present moment to lie inside the window from `nbf` to `exp`. Servers that validate the signing time in `iat` should tolerate a few seconds of skew.